Some teams run a router or orchestrator in front of specialist subagents and want to know which of those subagents could become skills and tools that a single main agent loads on demand. Auditing the subagents, choosing which to fold, merge, keep or call as tools, carrying out a fold into a skill, and checking afterwards whether the fold held up are the jobs covered by the skill named `single-agent-loop`. Anthropic publishes it as `skill/SKILL.md` in the GitHub repository anthropics/single-agent-loop-kit, and it makes the move toward one agent loop in stages.